# Worked example: adjusting quality as a Zoom Video SDK session grows

The Zoom plugin, a partner-built Claude plugin at `partner-built/zoom-plugin` in Anthropic's knowledge-work-plugins repository, has a guide in its video-sdk skill on rendering with `attachVideo()` in the Zoom Video SDK for Web. Two of its sample functions work together to match video quality to meeting size.

The first maps a layout to a `VideoQuality` level:

```javascript
function getQualityForLayout(totalParticipants, isSpotlight = false) {
  if (isSpotlight) {
    return VideoQuality.Video_720P;
  }
  if (totalParticipants <= 4) {
    return VideoQuality.Video_360P;
  }
  if (totalParticipants <= 9) {
    return VideoQuality.Video_180P;
  }
  return VideoQuality.Video_90P;
}
```

The second applies that level by re-attaching each video:

```javascript
async function updateVideoQualities() {
  const participants = client.getAllUser().filter(p => p.bVideoOn);
  const quality = getQualityForLayout(participants.length);

  for (const participant of participants) {
    await stream.detachVideo(participant.userId);
    const element = await stream.attachVideo(participant.userId, quality);

    const container = document.getElementById(`video-${participant.userId}`);
    if (container) {
      container.innerHTML = '';
      container.appendChild(element);
    }
  }
}
```

Suppose three people have video on. The count is at most 4, so the level is `Video_360P`.

Now seven people are present, and six of them have video on. The filter keeps only users whose `bVideoOn` flag is true, so the count passed along is 6, and the level becomes `Video_180P`. For each of the six, the function detaches the old video, attaches again at the new quality, empties the container and appends the fresh element.

With twelve people on video, the count exceeds 9, and every tile drops to `Video_90P` thumbnails.

A spotlighted or active speaker is a separate case. Calling `getQualityForLayout(12, true)` returns `Video_720P`, because the spotlight test runs before the size tests. `updateVideoQualities()` never passes that second argument, so it assigns one quality to everyone it processes.